# Choosing a Voyage AI embedding model for a Claude application

An embedding is a numerical representation of text that lets you measure semantic similarity. Anthropic does not offer its own embedding model, so a Claude application that needs semantic search gets its vectors from another provider. Voyage AI by MongoDB is one such provider, and it is worth assessing several vendors before committing. If you use Voyage AI, these questions lead to a model.

**Does the content include images or video?** Use `voyage-multimodal-3.5`, which embeds text, images, and video.

**Do you need chunk-level and document-level retrieval?** Use `voyage-context-4`.

**Does the work belong to a specialized domain?** Three models target particular fields:

| Domain | Model |
| --- | --- |
| Legal tasks | `voyage-law-2` |
| Code retrieval and agentic coding | `voyage-code-4` |
| Finance-related tasks | `voyage-finance-2` |

**Is it general-purpose text?** Choose by what matters most to the application:

| Priority | Model |
| --- | --- |
| Best quality | `voyage-4-large` |
| Lowest latency and cost | `voyage-4-lite` |
| Balanced performance | `voyage-4` |

A search tool over contracts therefore points to `voyage-law-2`, and a coding agent that looks up functions in a repository points to `voyage-code-4`. A general help-center search where speed and spending dominate points to `voyage-4-lite`.

One setting accompanies the model choice. For every retrieval task, including retrieval-augmented generation (RAG), tell Voyage AI what kind of text you are sending. Embed the stored content with `input_type="document"` and the search text with `input_type="query"`. Do not leave the parameter out, and do not pass `input_type=None`. Declaring the type can produce better dense vector representations for retrieval, which can raise retrieval quality.